**`setup_agent.py`, `update_agent.py` and `agent_config.py`**

`setup_agent.py`, `update_agent.py` and `agent_config.py` were Python scripts in the old anthropics/claude-cookbooks version of the Sentry × Claude Managed Agents example. All three were removed when the example moved to anthropics/claude-quickstarts. In the current version, the vault, environment and agent are defined in `agents/sentry-triage/*.yaml` and created with `./agents/setup.sh` and the `ant` CLI, so these Python files are no longer part of the example.